**Review habits described in the anthropic-sdk-ruby CLAUDE.md**

The CLAUDE.md of anthropic-sdk-ruby reports that "How do we already do this elsewhere?" is usually the first question asked in review. It also sets a limit on what a fix may contain. New public surface, such as a `BaseTool` DSL keyword, a constructor option or an env-var name, is a maintainer call and is not something to slip into a fix.